Required ordering, in the Claude Security plugin's Early Reachability Audit, is the earliest state in which a protocol permits a given message type to be processed. Claude records it per message type, citing the spec section or the intent source it was reconstructed from. The dispatch guards under test are never used as that source, since "a missing guard must not erase the requirement it fails to enforce." A message type with no written definition and no intent declared in the code is recorded as unconstrained.